**`url`, `base64` or `text`: which source type for files in a user message? Self-hosted Claude Managed Agents.**

Use `base64` for an image. For a document, use either `base64` or `text`, since `text` is an extra option for documents. These are the replacements for a `url` source, which is the one with a condition attached: it loads only when your server calls the Claude API with no model gateway. Under any other setup, the model gets just the URL rather than the image or document that it points to. If you aren't sure how your server reaches its models, avoid `url` in user messages.